The security guidelines in the Zoom plugin's Meeting SDK authorization reference pair three practices with three things to avoid when handling the JWT (JSON Web Token) signatures that authenticate users joining meetings. Signatures should be generated server-side, and the SDK Secret should not be exposed in client code. Expiry times should be short, and long-lived tokens should not be used. The user should be validated before a signature is generated, and none should be generated for unauthenticated users.